**Could someone paste a complete Ruby definition of a coding agent for Claude Managed Agents, with no web access? I keep second-guessing the syntax.**

This one runs `claude-opus-5-6` with the `auto` permission policy and both web tools off:

```ruby
agent = client.beta.agents.create(
  name: "Coding Assistant",
  model: :"claude-opus-5-6",
  system_: "You are a helpful coding assistant.",
  tools: [
    {
      type: "agent_toolset_20260401",
      default_config: {permission_policy: {type: "auto"}},
      configs: [
        {name: "web_fetch", enabled: false},
        {name: "web_search", enabled: false}
      ]
    }
  ]
)
```

Two Ruby details are easy to miss. The model ID is written as a Symbol, and the system prompt keyword is `system_:`, whose trailing underscore avoids shadowing `Kernel#system`. Under `auto`, a tool call can pause for your approval, so the code that streams session events must answer it. Answer `deny` when nobody is watching the run.